An administrator who is asked to "delete the encryption key" for a Claude organization should first find out which object is meant. One object is the actual key, which sits in the company's key management service (KMS). The other is an entry on Claude's side that only refers to the key. This two-part arrangement is how customer-managed encryption keys (CMEK) work, and removing either object is a distinct operation from removing the other.